Invoices & Payments for GoHighLevel, a MakeBox plugin in the Claude marketplace, includes eight skills: `check-unpaid-invoices`, `more-gohighlevel-tools`, `record-payment`, `remind-about-invoices`, `review-payments`, `send-invoice`, `set-recurring-invoices` and `void-invoice`. Each skill has a short description of what it does and when to use it. Seven concern invoices and payments, while `more-gohighlevel-tools` handles the other parts of GoHighLevel.